**One of our Docker Compose hosts has no reload message in its logs, but I recreated its containers. Am I blocked? We're replacing the CA of the server certificate we supplied for a Claude Enterprise MCP tunnel.**

That depends on timing. If you created that host's containers again after copying the new certificate files, it counts as no longer serving the old certificate, and the log line isn't needed. Containers recreated before the copy don't qualify.

Each host has to satisfy one of two conditions before you continue: containers created again after the copy, or `TLS certificate reloaded` appearing in `docker compose logs --since 1h mcp-proxy` with a time after the copy. Hosts can qualify in different ways, for example one through recreated containers and the rest through the log line.